**Q: My notes from the old `cma-mcp` setup have an inline `--config` command for creating the environment. Does that still apply in the quickstarts version?**

It doesn't. The inline `--config` command is gone from the Managed Agents MCP server example now that it lives in anthropics/claude-quickstarts under `managed-agents/mcp-server-typescript`. In Claude Managed Agents, an environment is the sandbox that you define once and then run agents in through sessions.

For the new version of the example, that environment is defined in a file called `environment.yaml` and created with the `ant` CLI. This is one of five setup changes made in the move from claude-cookbooks, so update your notes to use the file and the CLI.